**Q: How can I show users Claude Opus 5.6's longer progress updates without exposing its reasoning?**

A beta display setting in the Claude API handles this. Updates longer than a sentence or two arrive as progress-update `thinking` blocks, which are empty by default. Two steps make them visible.

First, send this with the `thinking-display-updates-2026-08-18` beta:

```text
thinking: {"type": "adaptive", "display": "updates"}
```

Each progress-update block then holds a summary of its update, and the model's reasoning stays hidden.

Second, show users the `text` blocks plus each `thinking` block that has text. The `text` blocks carry the plan and most short updates from Claude Opus 5.6, so rendering both types covers short and long updates alike.